**Q: We run our own OpenID Connect server in-house, and it isn't one of the providers Anthropic lists. Does that rule out Linked billing?**

It doesn't. In the Linked billing beta on the Claude API, your back end proves who it is with short-lived tokens that your own identity provider issues, and Anthropic accepts them through Workload Identity Federation. When your provider isn't among the listed identity providers, you can register any OpenID Connect provider as a federation issuer, so your in-house server qualifies by that route. In the Claude Console, the app's **Client authentication** tab has a **Register a new issuer** option for adding one. This setup requires the Admin role in your Claude organization.